An `openshell policy update` change, which edits an NVIDIA OpenShell sandbox's network rules, is loaded by a running sandbox within about ten seconds. Adding `--wait` makes the command block until the load has happened; on a stopped sandbox that flag times out. The change is tied to that single sandbox and persists when it is stopped and started. In the anthropics/claude-quickstarts OpenShell demo for Claude Managed Agents, a rule that every new session should get therefore has to go into `policy.yaml`, the policy file from which new sandboxes are created.